**Our organization has a strict Claude Approvals policy. I assume a rule I add in my repo just stacks on top, and the stricter one wins?**

That assumption is unsafe. A rule that you add to your repository's Claude Approvals policy can replace the organization policy's rules, even when they're stricter than yours.

To keep an organization rule in force, set this on the rule in the organization policy:

```yaml
nested: inherit
```

Order matters: make that change before you add your repository rule. Consider the reach as well, because setting `inherit` affects every repository that the organization rule matches, and not only the one you're working on.